**Q: Claude Code keeps sandboxing `cd build && docker compose up` even though I excluded `docker *`. I figure I just need to exclude `cd` as well so both halves are covered?**

Adding a `cd` entry doesn't change the result. It's true that `sandbox.excludedCommands` entries must cover every command in a Bash call before the call leaves the sandbox, but some call shapes stay sandboxed even then. A directory change is one of them: Claude Code can keep a call sandboxed when it contains `cd`, `pushd`, or `popd`, wherever it appears in the call.

So `cd build && docker compose up` stays sandboxed under a `docker *` entry. Swapping `cd` for `pushd` gives the call another shape from the same group.